**Q: What changes if I hook up our project tracker and calendar before using the capacity-plan skill in Anthropic's Operations plugin?**

Each connection adds its own instructions for Claude. With a project tracker connected, the skill tells Claude to pull current workload and ticket assignments automatically, and to show upcoming sprint or quarter commitments for each person. With a calendar connected, it tells Claude to factor in PTO (paid time off), holidays and recurring meeting load, and to calculate the actual available hours per person.

These steps apply only when the matching tool is connected. The Operations plugin, in Anthropic's knowledge-work-plugins repository, also works standalone, in which case you supply the context and details yourself.